The "Jurisdiction assumption" notice is included in the output of the international-expansion skill, part of the employment-legal plugin in Anthropic's claude-for-legal repository. It says the plan frames the expansion to the single country identified in intake, and that the outside-counsel briefing must be re-run if the plan is adapted for another country later. The notice explains why: local employment law, tax rules, employee-representation obligations and data-protection requirements "vary materially by country, region, industry, and headcount, and change frequently."